**The thread error table and Resumable Messages**

The thread error table for message threads applies when a Resumable Messages continue request (Claude API beta) returns an `error_code` that starts with `thread_`. Resumable Messages adds to it. To resume with the full conversation, either in a new thread or without `thread`, include:

- `system` and `tools`
- the earlier turns and the complete blocks
- the same token
- the same beta headers

The limit on fields that can change when resuming holds in a new thread too.